With the SDK tool runner, a developer's part in a Claude API agent shrinks to three steps: define each tool as a function, pass the list of functions to the runner, and retrieve the final message once the loop completes. The runner calls the API, checks `stop_reason`, runs tools, appends results and repeats. It is reached through the SDK's `beta` namespace. A complete Python example:

```python
import json

import anthropic
from anthropic import beta_tool

client = anthropic.Anthropic()


@beta_tool
def list_calendar_events(date: str) -> str:
    """List all calendar events on a given date.

    Args:
        date: Date in YYYY-MM-DD format.
    """
    return json.dumps(
        {"events": [{"title": "Existing meeting", "start": "14:00", "end": "15:00"}]}
    )


final_message = client.beta.messages.tool_runner(
    model="claude-opus-5-6",
    max_tokens=1024,
    tools=[list_calendar_events],
    messages=[{"role": "user", "content": "What do I have on March 30, 2026?"}],
).until_done()
```